**Why a streamed preview is not the agent's answer**

Claude Managed Agents, a beta product, normally delivers an agent's reply over the session event stream as a buffered `agent.message` event, sent once the model request behind it has finished. Event deltas are an opt-in addition. After an `event_start` announces the upcoming message, `event_delta` events carry pieces of its text while the model is still writing. Three properties separate this preview from the real record.

The first is that delivery is best effort. A server under load may shed deltas for an event. The client is then left with a contiguous prefix, meaning the opening part of the text with no holes in it, and no more deltas follow for that event. The complete text still comes through in the buffered `agent.message`, which is why an accumulated preview must never be handled as final.

The second is that previews leave no trace. `event_start` and `event_delta` live only on the open stream. A later call to `GET /v1/sessions/{session_id}/events` will not return them, and neither will the event history of any session thread.

The third is narrow scope. A preview contains assistant text only, and only from the single thread that the connection is reading. Tool use, tool results and MCP results are never shown ahead of time as deltas.

Taken together, these properties assign different jobs to the two kinds of event. Deltas are for painting text on a screen early. Anything that stores, parses or acts on the agent's reply should read the buffered `agent.message`, which arrives whole whether or not deltas were dropped.